**What starts the deletion countdown for a Claude chat**

The moment a conversation was begun does not decide when it is deleted in a Claude Enterprise organization that has set a time limit on stored data. The countdown runs from the most recent message. This reflects the principle behind the Enterprise plan's custom data retention controls, which measure from last observed activity. One exception applies: a custom period set for projects supersedes the custom period set for chats.